The Projects page in Claude Enterprise organization settings is where the new version of projects is turned on or off and where you choose which roles can use it. Its required permission is Owner access (Manage), a beta permission that gives a custom role all the admin permissions of an Owner. Admins, along with custom roles that can manage members, see the Projects page as read-only.